**I always run long in client reviews. How does Claude for Financial Advisors suggest splitting up the time?**

The plugin's pre-meeting template proposes an agenda for a meeting of 30–45 minutes, with six items:

1. Welcome and life updates: 5 min
2. Markets in plain English: 5 min
3. Your portfolio, covering performance and positioning: 10 min
4. Planning opportunities: 10 min
5. Open discussion items: 5 min
6. Action items and next meeting: 5 min

The portfolio and planning items get the longest slots, at ten minutes each, and the other four take five minutes apiece. The agenda is section 6 of the prep document that the `/pre-meeting` skill builds.